**Comparison: an app's own Claude sign-in versus your login page in the middle**

An installed app that waits for the result of Sign in with Claude (beta) has two permitted routes. In both, the result must arrive on the device that began the sign-in.

| | App runs the sign-in | App opens your login page |
|---|---|---|
| App creates | `state`, `nonce`, code verifier | Its own `state` and code challenge, sent to your page |
| Your page's role | None | The app's OAuth server, per RFC 8252 |
| App receives | The callback | A single-use code and nothing else |
| App checks | `state` and `iss` | `state`, then redeems the code with its verifier |

On the first route, the kind of app determines the redirect URI. A desktop or CLI app can use a local one. A mobile app can use an HTTPS URI of its own that opens the app, and the server behind that URI must throw away the code and redirect to an error page if a browser loads it instead.

On the second route, your page may deliver its code in just one way: a redirect to a registered URI that the app receives on the device. The page requires an exact match on that URI, with a local URI's port as the sole exception. An HTTPS URI that lands in a browser gets the same treatment as above, with its server discarding the code and redirecting to an error page.

Neither route relaxes the shared rules. The app never accepts a pasted callback URL or a pasted code from the callback. Sign-ins aren't started where the callback can't reach the originating device. A CLI running over SSH asks the user to forward the port of the local redirect URI.